Fewer tokens can mean a bigger charge. Writing 15,000 tokens costs $0.30, while reading 50,000 costs $0.20, when each output token is priced at five times an input token. That ratio holds for Claude Opus 5.6, at $20 and $4 per million tokens respectively. These amounts come from Anthropic's example of a 1-hour Claude Managed Agents coding session, where $0.08 of session runtime is the smallest piece and the total reaches $0.58 USD.